**Question:** How can I tell if our MCP tunnel in claude.ai is one of the early preview ones? Its CA needs replacing and I don't want to follow steps meant for something else.

**Answer:** Look at the tunnel's page, which an Owner or Primary Owner opens from **Organization settings > Tunnels** in claude.ai. Any one of these signs marks a research preview tunnel:

- The page shows a **Beta** badge.
- The page shows **Beta token**.
- The page has no **Connect tokens** section.

If one applies, read "Upgrading from research preview" before you start a Claude Enterprise certificate authority (CA) replacement. If none applies, choose the replacement procedure by what you supplied at deployment: no certificate, a CA and its key, or a server certificate.